**Message Batches API and prompt caching for PDF volume**

The Message Batches API processes many PDFs in one request, and prompt caching improves performance on documents that are analyzed repeatedly. Together they are the two approaches for scaling PDF work on the Claude API. In Python, each batch entry has a `custom_id` and `params`; `pdf_data` is a base64-encoded PDF:

```python
message_batch = client.messages.batches.create(
    requests=[
        {
            "custom_id": "my-first-request",
            "params": {
                "model": "claude-opus-5-6",
                "max_tokens": 1024,
                "messages": [
                    {
                        "role": "user",
                        "content": [
                            {
                                "type": "document",
                                "source": {
                                    "type": "base64",
                                    "media_type": "application/pdf",
                                    "data": pdf_data,
                                },
                            },
                            {"type": "text", "text": "What are the key findings in this document?"},
                        ],
                    }
                ],
            },
        },
    ]
)
```